**Q: I have a helper that converts each response into my own message format and reconstructs the blocks before the next request. Safe to keep once thinking is enabled?**

Not if it touches the thinking blocks, the content blocks that carry Claude's reasoning. In a tool loop with thinking on the Claude API, those blocks must go back unchanged, and the API returns a 400 error if your loop edits or rebuilds them.

Append the whole response as the assistant message, and do it before the tool result. In Python:

```python
messages.append({"role": "assistant", "content": response.content})
messages.append({"role": "user", "content": results})
```

`results` is your list of `tool_result` blocks. Keep your own format for display or logging, and pass `response.content` itself to the next request.